**We installed the Claude Security plugin expecting it to keep watch over our repositories and to run on Claude Mythos. Which setting did we miss?**

There is no missed setting, because those needs belong to a different offering with a similar name. The Claude Security plugin is a Claude Code plugin that runs scans in your session, from your shell, or in GitHub Actions.

If you want a managed service that monitors your repositories, or you want scans that run on Claude Mythos, choose the Claude Security product instead. That product is available on the Enterprise plan, and it is described at https://claude.com/product/claude-security.